**We bypassed inspection for the tunnel client, so the proxy can't see any secrets now. Am I right?**

*Claude Enterprise MCP tunnel, TLS-intercepting forward proxy.*

One secret is still visible. The exemption covers the tunnel client's connections and hides the connect token, but the setup component's requests still pass through inspection, and its setup token is readable there. Any forward proxy that intercepts TLS can read a setup token, under either inspection choice.

That token carries real power: whoever holds it can add a certificate authority (CA) to the tunnel or revoke one. So with the tunnel client exempted, you are still trusting the forward proxy with a credential that controls the tunnel's CAs.